**Recovering from edited history without removing thinking blocks by hand**

A developer who has edited conversation history and hit the Claude API's 400 "The block is bound to a different conversation" on a model like Claude Opus 5.5 or Claude Fable 5.1 doesn't have to delete thinking blocks manually. The request can be sent again with a beta enabled and one added field. The header carries the beta:

```
anthropic-beta: thinking-binding-controls-2026-08-01
```

The field sits inside the `thinking` parameter, under `block_binding`, and takes the value that the error message itself suggests:

```
thinking.block_binding.prefix_mismatch_behavior: "drop_block"
```